Last spring a craft-brewery marketplace took several repositories out of its GitHub App installation. Now its developer worries that re-adding them would silently restore Claude's old access in Slack, so he empties both repository lists through the API.

That doesn't remove it. A Claude Tag Bundle, which grants Claude access in Slack channels or workspaces, keeps access that its lists leave out even after both lists are cleared with the Claude Tag API (beta, Claude Enterprise organizations only). Such access has to be changed in claude.ai. His case matches the one exception: adding `owner/*` drops access to repositories that the GitHub App stopped reaching in that GitHub organization.

```json
{"repositories": ["acme/*"]}
```

That entry grants write access to every repository the GitHub App reaches in `acme`, now and later. Other unlisted access, such as to personal accounts' repositories, still needs claude.ai.